"Not found" is weak evidence that a credential is gone. Say a cleanup job resends a `DELETE` for a credential in a Claude Tag Bundle and receives `404`; the credential could still exist under another ID, because a person replacing its secret in claude.ai triggers an ID change. The job should fetch the Bundle's credential list and search for the same name and hosts before recording the deletion. This is how credential IDs behave in the Claude Tag API, a beta limited to Claude Enterprise organizations.